**`TitledSingleSelectEnumSchema`**

`TitledSingleSelectEnumSchema` describes a single-select enum in which every value has a display name. SEP-1330, a Model Context Protocol (MCP) proposal created on 2025-08-11, defined it as the standards-compliant replacement for the non-standard `enumNames` property. Each entry of its `oneOf` array holds `const`, the enum value, and `title`, the name displayed for that value. The TypeScript type:

```typescript
export type TitledSingleSelectEnumSchema = {
  type: "string";
  title?: string;
  description?: string;
  oneOf: Array<{
    const: string; // Enum value
    title: string; // Display name for enum value
  }>;
};
```

SEP-1330 records the accepted design, and the current MCP specification remains the authority.